A client may hold the URI of an Agent Skill that a Model Context Protocol (MCP) server never listed, since servers with large, generated, or otherwise unenumerable catalogs can answer `skills/list` with an empty or partial result. The client can still obtain that skill's entry by asking for it by URI. The method for this single lookup is `skills/get`, part of the Skills Extension design recorded in SEP-2640, created on 2026-04-23 and preserved as a Final proposal.